**Why do I get a 400 from Claude Opus 4.6 on Bedrock after upgrading the Anthropic SDK?**

*Nothing in my code changed. I updated to the newest Anthropic SDK, and calls to `global.anthropic.claude-opus-4-6-v1` on Amazon Bedrock started failing with 400 errors.*

The likely cause is the API version that the SDK sends. The latest version of the Anthropic SDK sends API version `2026-10-21` by default, and it does so through Amazon Bedrock too. The Claude models numbered 4.6 or lower on Bedrock's `bedrock-runtime` endpoint (the one serving the `InvokeModel` and `Converse` APIs) don't support `2026-10-21` on Bedrock. A request to one of them that carries this version can return a 400 error. Claude Opus 4.6 falls in that group, so go back to your earlier SDK version and pin it.